**A check that falls to the engineer every time**

Neither Docker, Helm, nor Argo CD looks at the signatures that Anthropic's release workflow applies, so verification is a manual step preceding each install or upgrade of a Claude Enterprise MCP tunnel. Three items need it: one Helm chart, one proxy image, and one client image. Under `us-docker.pkg.dev/anthropic-public-registry`, they are named `charts/tunnel`, `images/tunnel-gateway`, and `images/tunnel-client`.